A recent `claude_chat_viewed` or `claude_chat_created` entry in the Activity Feed confirms that a chat ID is right. If Anthropic's Compliance API still cannot read that chat, two explanations remain. Either the chat was hard-deleted, through the API itself or by retention-policy expiry, or it is owned by an organization outside the scope of the key making the call. The error that prompts this check is a 404 of type `not_found_error` whose message begins `Chat conversation not found` and ends with the quoted `claude_chat_...` ID.